**Q: I want the binder-gauntlet validation data next to my design table. Can the two be joined on sequence, and where are the control scores?**

They can. A Binder Gauntlet run, as Anthropic's guide in anthropics/life-sciences describes it, produces `dossier.md`, the binder-gauntlet skill's validation dossier, and `dossier.csv`. The CSV has one row per design and per control, keyed by sequence so that it joins to `designs.csv`, the main design table. You will find the format in the skill's `references/dossier-template.md`. The run also writes `controls/reference-points.md`, which holds the scores that the control sequences received through your screen. Part 3 of the guide's scoring rubric, `rubric.md`, asks for that table.